**I'm new to education and noticed the name Teach For America next to Anthropic's on a Claude Academy course for teachers. What kind of organization is it?**

Teach For America is a leadership development organization. It serves those who want to co-create a more just world alongside young people in their communities, and it has a network of over 72,000 alumni. The name appears there because Teach For America is Anthropic's partner on AI Fluency for K-12 Educators, the Claude Academy course you saw. In that partnership it played a central role in shaping the course, including applying its pedagogical expertise so that the material reflects how educators actually teach and learn.